Priya runs operations at a small furniture importer and sits in five or six calls a day. Her notes pile up in a meeting app, and whenever she wants Claude's help with something that was said on a call, she has to copy text across by hand. She wants Claude to read that material directly.

Meeting.ai, a connector in the Claude marketplace, is built for this. Its listing describes the purpose in one line: "Record, read, and share your meeting notes with Claude." Priya chooses "Add to Claude" on the listing and connects Claude with her Meeting.ai account. After that, Claude has access to three kinds of material from her meetings: the summaries, the transcripts, and the visual notes. She can then ask about a call without pasting its contents into the chat.